**Q: As far as I remember, only checkbox-style boolean fields can have a default in MCP elicitation. Still true?**

That memory describes the situation before SEP-1034. In the Model Context Protocol, elicitation lets a tool request information on demand, with a schema describing each field. Originally `BooleanSchema` was the only primitive in that schema with default value support. SEP-1034, a proposal created on 2025-07-22 that has Final status, extended defaults to the three other primitive types: `StringSchema`, `NumberSchema` and `EnumSchema`. Text inputs, numbers and enum selections can therefore each carry a default under that design. Since the SEP records the design as accepted and is not updated afterward, check the current MCP specification for the authoritative rules.